The CI check on Beatriz's invoicing plugin for Claude Code passes one day and fails the next with no code change. The cause is the stand-in billing service: a model improvises its replies, and they differ each time.

That stand-in is a `type: agent` mock in `claude plugin eval` (Claude Code v2.1.269 or later), answered by the judge model. Replay makes it steady. After a run that completes without an error or abort, Beatriz opens `ADOPT.txt` in `mock-recordings/` under the results directory and copies each recording into the `.replay/<server>/` directory it names. Later runs answer the identical call from the recording, with no model call.

For the pipeline to benefit, she commits `mocks/.replay/` together with the rest of `mocks/`, which makes CI runs repeatable.